In a code review for a choir's rehearsal-planning app, a comment above the upload code reads "gone for good after an hour." The Java app sends concert running orders to Claude with a one-hour lifetime, and the author plans to repeat that sentence on the app's help page.

The reviewer flags the claim. In the Claude Files API, `expiresInSeconds` sets when an uploaded file expires, and a message that references the expired file fails. Expiry, however, isn't a guaranteed-deletion control.

```java
client.files().upload(
    FileUploadParams.builder()
        .file(Paths.get("/path/to/doc.pdf"))
        .expiresInSeconds(3600L)
        .build());
```

This code, on Java SDK 2.56.0 or later with no beta header, makes the file expire 3,600 seconds after the upload. It does not support a promise that the data is gone. Before relying on expiry for data handling, the team should read the File expiration section of Anthropic's Files documentation.